**My Claude Code plugin ships an MCP server as an MCPB bundle with its own `user_config`. Can those values be set at install time from the shell?**

Yes, on Claude Code v2.1.285 or later. Pass them to `claude plugin install` with `--config`, writing each key with the server name in front, in the form `<server>.<key>`.

If you pass a key that isn't declared, the warning for such a plugin reads `isn't declared in this plugin's userConfig or by its bundled MCP servers.`, and the known keys it lists include the bundled server's keys.

One exception applies: when the manifest references the bundle by URL, Claude Code doesn't read it during install. Its keys are missing from the list, and the message tells you to configure it in `/plugin`.